**Change ticket: restore service after an MCP tunnel compromise (Helm values kept, Argo CD)**

**Product:** MCP tunnels in Claude Enterprise

**Position in the response.** The old tunnel is archived and its tunnel stack is stopped. Of the four remaining stages, three are closed in order: connectors removed, Anthropic notified and incident investigated, stored credentials deleted. This ticket covers the fourth, in which the Owner and the engineer set up a new tunnel.

**Precondition.** The old tunnel's banner did not say "This is a beta tunnel," so its Helm values can be kept.

| # | Who | Action |
| --- | --- | --- |
| 1 | Engineer | Rebuild or replace the cluster, because it could be compromised. This precedes file selection and the Helm setup. |
| 2 | Owner | Create the new tunnel. |
| 3 | Engineer | In the Argo CD Application, change `tunnel.id` and `tunnel.domain`, and set `tunnel.connectTokenSecret` to the Secret of the new token. |
| 4 | Engineer | Write the current `setup.skip` value in this ticket, then set `setup.skip: false`. |
| 5 | Engineer | Follow the Helm setup and sync. |
| 6 | Engineer | After the first successful sync, put back the recorded `setup.skip` value and turn automated sync on again. |
| 7 | Owner | Add the connectors again with their new URLs. |

**Notes**

- Steps 3 and 4 fall after the Owner creates the tunnel and before the install.
- The Application's name doesn't change. Reusing it is safe because its stack is stopped.
- Step 7 is required because connectors don't carry over. The Owner earlier removed each custom connector that pointed at the old tunnel domain, in Organization settings > Connectors (https://claude.ai/admin-settings/connectors).